A startup's first infrastructure hire deploys the team's Claude Code sign-in service to Cloud Run, copies the URL Google assigned, and tries `/login`. The address is rejected.

This is expected with Claude apps gateway. By default a Cloud Run `*.run.app` URL resolves to a public address, and the `/login` private-network check rejects public addresses. Developers need a hostname that resolves privately. The Google Cloud worked example, which is not a supported production deployment, describes two ways to get one: an internal Application Load Balancer in front of the service, or internal-only ingress with private DNS for `*.run.app`. Cloud Run provisions neither.

Sign-in can be verified only once the gateway serves on a private hostname. In the meantime, she can confirm from the Cloud Run logs that the container booted.